The fullscreen startup dialog is an offer Claude Code may open when you start in the classic renderer and haven't saved a `tui` setting. Accepting relaunches Claude Code the same way `/tui fullscreen` does, with the same session state carried over, and the setting is saved once the relaunched session has started successfully. Choosing **Not now** ends the offer on this machine. Claude Code also stops after showing the dialog on three launches, answered or not. Fullscreen rendering is a research preview.